**Q: Where would the request ID, the human-readable message, and the error list each go in a Pydantic schema for a Claude-generated API body?**

Give each one its own small class, then join them in a top-level model. This is a complete schema for structured outputs, the feature that makes Claude's response follow a JSON schema:

```python
from pydantic import BaseModel


class Payload(BaseModel):
    message: str


class APIError(BaseModel):
    code: str
    detail: str


class Metadata(BaseModel):
    request_id: str


class APIResponse(BaseModel):
    status: str
    data: Payload
    errors: list[APIError] | None = None
    metadata: Metadata
```

The message lives in `data`, each error is a `code` and `detail` pair inside `errors`, the request ID sits in `metadata`, and `status` is a top-level string. In the Anthropic Python SDK, pass `output_format=APIResponse` to `client.messages.parse` with a supported model such as `claude-opus-5-6`.